**The "DO" list for MCP credentials in Claude Code plugins**

The plugin-dev MCP authentication reference, which covers Model Context Protocol servers in Claude Code plugins, recommends six security practices. Tokens should be referenced through environment variables, and the required variables documented in the README. Connections should always use HTTPS or WSS. Developers should implement token rotation, store tokens in environment variables rather than files, and let OAuth handle authentication when it is available. The first practice looks like this:

```json
{
  "headers": {
    "Authorization": "Bearer ${API_TOKEN}"
  }
}
```